The `oss-review` skill in Anthropic's `ip-legal` plugin (claude-for-legal repository) sets a decision posture for copyleft-trigger analysis, the question of whether a license's copyleft obligations are activated. When that analysis turns on a contested question, the skill tells Claude to flag it for attorney review and surface the factors cutting both ways. Its examples of contested questions are AGPL's "interacts over a network," GPL-3.0's "conveying," and LGPL linking scope.